# Three boundaries around a self-hosted Claude Managed Agents server

A team that runs Claude Managed Agents on its own server has three boundaries to understand: data that goes out, people who reach the server, and what those people see once they are in. Risk detection, the feature that has Claude review agent sessions every day and flag risky behavior, touches all three.

## Data that goes out

Each risk detection check sends the content of every session that it reviews to your inference provider. A credential that appears in a tool result travels with that content. The reviews are calls to Claude Haiku 5.5, and they are billed to your organization. For the wider account of what leaves your network, read *Data and access in self-hosted Claude Managed Agents* at https://platform.claude.com/docs/en/managed-agents/self-hosted-data-and-access.

## People who reach the server

That same guide on data and access also explains who can reach the server, so it answers both the outbound question and the inbound one.

## What people see in the console

The server has a console, which is where you click **Run check** to start a risk detection check immediately. Sign-in for this console is something that you set up. *Use the console on your server*, at https://platform.claude.com/docs/en/managed-agents/self-hosted/console, covers that setup and describes who sees what.

| Question | Guide |
|---|---|
| What leaves our network? | Data and access in self-hosted Claude Managed Agents |
| Who can reach the server? | Data and access in self-hosted Claude Managed Agents |
| How do we set up console sign-in? | Use the console on your server |
| Who sees what in the console? | Use the console on your server |

Risk detection is not available on every server, so confirm its availability details before planning around it.